An engineer at a commercial bakery chain is sketching how its recipe-scaling tool could keep safety data in a company bucket, with colleagues handling review. Her sketch shows no arrow from the bucket back to Anthropic.

On Claude Platform, this setup is Enterprise Frontier Safeguards (EFS), which allows an organization to bring its own storage and do its own review. Eligible enterprise organizations get it by accepting the terms on the Programs page in the Claude Console.

The sketch needs arrows in both directions. With customer-owned storage, Anthropic's systems write Sealed Safety Data to the bucket and then read it back to run automated safety monitoring, the check of prompts and responses for misuse. That check still runs in EFS workspaces. It is fully automated, so no person sees the content at this step.